Context management is the key challenge of hierarchical multi-agent systems, according to Anthropic's guide "Building Effective AI Agents". The orchestrator, the central agent that delegates to specialists, may find that its context grows too complex for one agent to manage effectively. The guide says this complexity manifests as context window overflow, degraded reasoning performance and coordination failures between agents.